**What If the Detective Built This: An Overview**

What If the Detective Built This is a plugin in the Claude marketplace on claude.com, credited to an author named Lex. A plugin in that marketplace is something a user adds to Claude, and this one's listing opens by stating its purpose: "Find out what actually happened before anyone acts."

The listing ties one of the plugin's outputs to a particular request. When a user asks to have the Detective take a look, the plugin gives what Lex's listing calls a "plain-verdict review."

Two parts of that review concern where evidence comes from. The first is the evidence chain, the linked set of records that supports a conclusion. The listing says this chain is rebuilt from the user's own records.

The second part concerns the parties involved. According to the listing, every party that could cause the problem, or could hide it, is checked against a record it does not control. A party's own account of events is therefore set beside evidence that lies outside that party's hands. The listing states explicitly that this test is not limited to outsiders: the user's own monitors, dashboards and vendors are included among the parties to be checked in this way.